Nothing on the other team's page matches the certificate value that Omar just printed. He maintains a dive shop chain's gear-rental assistant, which had been attached to the training school's connection, and he swapped in a new certificate partway through the repair.

He is comparing the wrong value. His Claude Enterprise MCP tunnel install uses a server certificate that the setup component issues. An Owner found the install's certificate authority (CA) fingerprint revoked under **Certificates** on the correct tunnel, so the CA that setup created was replaced. In that situation the old fingerprint is recorded and used for two cleanup steps:

- Comparing fingerprints with the wrong tunnel's installs, including stopped ones.
- Revoking on the wrong tunnel's page, where an Owner revokes the CA with the old fingerprint unless another install there prints the same one.